The agent lifecycle in Claude Managed Agents has three operations. Update produces a new version of the agent's config. List versions returns the full history. Archive makes the agent read-only: sessions (running instances of the agent) that already exist keep running, but new sessions cannot reference the archived agent.